Weekly planning calls at a small architecture studio keep running over, because the first topic eats the hour. The office manager asks a colleague to build something that shows the agenda during the call and signals when a topic's time is up.

The meeting timer/agenda sample in the Zoom plugin's In-Meeting Apps guide (Anthropic's knowledge-work-plugins repository) covers this. It configures the capabilities `getMeetingContext` and `shareApp`. Each agenda item has a title and a duration in minutes, such as `{ title: 'Intro', duration: 5 }`, plus a status of `'pending'`, `'active'` or `'completed'`. A `tick` method runs every second:

```javascript
tick() {
  const item = this.agenda[this.currentItem];
  const elapsed = Math.floor((Date.now() - this.startTime) / 1000 / 60);
  item.elapsed = elapsed;

  if (elapsed >= item.duration) {
    this.alertTimeUp();
  }

  this.broadcastState();
  setTimeout(() => this.tick(), 1000);
}
```

Every tick broadcasts the state. Once elapsed minutes reach the item's duration, `alertTimeUp()` adds a `warning` class to the timer element.